**I've seen open-source projects where the people in charge are above the rules. What happens to rule-breakers in anthropics/k12-teacher-skills, and do maintainers get a pass?**

Maintainers are not exempt. Under the Code of Conduct of Anthropic's anthropics/k12-teacher-skills repository, participants who violate it may be warned, temporarily banned, or permanently removed from project participation. The project maintainers determine which of these consequences applies. The same document then turns to the maintainers themselves: those who do not follow the Code of Conduct, or who do not enforce it, may face the same consequences of a warning, a temporary ban or permanent removal.